**Reproduction steps and expected vs. actual behavior**

The content-rich debugging prompt example in Anthropic's guide "Scaling agentic coding across your organization" gives Claude Code five numbered reproduction steps. They are to start the app with `npm run dev`, open `http://localhost:3000/dashboard`, enter credentials, click "Sign In" and observe the 500 error in the browser network tab. The prompt then states expected behavior (a successful login, a JWT token and a redirect to `/dashboard` with status 200) against actual behavior (status 500, with the user remaining on the login page).